# Code review: a nightly job on Claude Managed Agents

The job under review makes these SDK calls on every invocation (outline only, arguments omitted):

```
agents.create()      # fresh agent each night
sessions.create()    # run the task
.archive()           # on the session, then on the agent
```

In Managed Agents, an agent is a stored, versioned configuration and a session is one run that points to it.

**Comment 1: move `agents.create()` out of the nightly path.** Creating the agent is a one-time setup step. Put it in a setup script or behind an `if agent_id is None:` guard, persist the returned `agent_id`, and have the job load that ID before it calls `sessions.create()`.

**Comment 2: a prompt change doesn't need a new agent.** The author explained that recreating the agent picks up edits to the system prompt. `POST /v1/agents/{id}` does that job: any update that changes the agent yields a new version. For reproducible nightly results, pin the session to a version with `{type: "agent", id, version}`.

**Comment 3: delete both `.archive()` calls.** Archiving cannot be reversed on any Managed Agents resource, because no unarchive operation exists. An archived agent, environment, session, vault or credential turns read-only, and an archived memory store blocks writes. Sessions should not be archived as cleanup, and neither should a production agent, environment, vault or memory store.

**Comment 4: after comment 1, the archive call would break the job.** New sessions can't reference an archived agent, so archiving the shared agent tonight would stop tomorrow's session from using it. Archived environments and memory stores are closed to new sessions too. Sessions that already exist carry on, although whatever they write to an archived memory store does not reach it.